PHP, Ruby and Rust projects each install two things before calling Claude in Amazon Bedrock on the `bedrock-mantle` endpoint with the Anthropic client SDK. These are the commands, grouped by language:

```bash
# PHP
composer require anthropic-ai/sdk aws/aws-sdk-php

# Ruby
bundle add anthropic
bundle add aws-sdk-core

# Rust
cargo add anthropic --features bedrock
cargo add tokio --features macros,rt-multi-thread
```

The companion to the SDK is `aws/aws-sdk-php` for PHP and `aws-sdk-core` for Ruby. For Rust it is `tokio`, and the `anthropic` crate itself must have its `bedrock` feature enabled.